To save space, a geometry-proof tutor on Claude Mythos 5.1 keeps the reasoning from the first and latest turns and removes what lies between. Later blocks start failing on the Claude API.

Mythos 5.1 has preserved thinking, and its check accepts only a contiguous window of the original `thinking` blocks. Adjacent blocks within one turn count as one. Take a history with blocks A, B, C, D and E. Sending C, D, E is accepted: a run was dropped from the front, oldest first. A, B, C is accepted as a drop from the back, and B, C, D combines the two. After a compaction block, the front means the oldest thinking following it.

Sending A, D, E leaves a gap, so D fails along with E. Reordering fails the same way. The tutor should trim from the ends only and record each strip.